Attachments downloaded from an electronic health record (EHR) system may come without a useful file extension, which matters for a tool that reads the format from the extension. The fix in Anthropic's Claude for Healthcare plugin is the `--content-type` flag of the doc-extract script, given a value like `application/pdf`. An extension-less PDF is then extracted by `pdftotext` rather than liteparse, because liteparse will not accept extension-less files.